An intact audit trail needs a record of removals. For that reason, each time Claude removes a community skill through the Legal Builder Hub, it is to add a new entry at the end of `install-log.yaml`, giving `uninstall` as the action along with a timestamp. The requirement is the fourth safety rule, "Log the uninstall", in the hub's `uninstall` skill from Anthropic's claude-for-legal repository.